**How to go from nothing to a tested shopping agent with the Claude for commerce plugin**

Claude for commerce is an open-source blueprint for shopping and merchant agents built on Claude. Its Claude Code plugin offers four commands, and three of them form a sequence for a new project. Clone github.com/anthropics/commerce-agents and install the plugin by following the repository README, then work through these steps in Claude Code.

**1. Scaffold the agent.**

```
/scaffold-commerce-agent
```

Expect questions about your stack. The command repeats its plan back to you and then generates a shopping agent, a merchant agent, or both, built on the reference packages. For a storefront assistant, ask for the shopping agent.

**2. Add a flow.**

```
/add-commerce-flow
```

This command works on an agent that already exists and adds a single flow. It copies the skill for that flow, wires up the tools the flow calls, and writes the flow's first eval cases. An eval case is a test of the agent's behavior.

**3. Build the eval suite.**

```
/author-commerce-evals
```

The result has three parts: a runner, an initial set of cases written against your own catalog, and a replay gate for continuous integration (CI).

The fourth command, `/review-commerce-agent`, applies when you already run an agent and want to compare it with the reference. While you work, the plugin's six skills load when the conversation matches them. Their topics are architecture, prompt caching, UI as tools, trust and safety, evals, and merchant operations.